**Q: I've planned media for a long time and know how much of the week goes to wrangling data. How bad was it at JAKALA before Claude?**

In JAKALA's Activation business, which handles media, campaign, and engagement delivery for global clients, senior planners on multi-market accounts were spending 40 to 60 percent of the week assembling data, building reports, and stress-testing hypotheses rather than making decisions. Anthropic's case study on JAKALA gives these figures for the period before Claude.

One complete optimization loop on a complex multi-channel account took 5 to 7 working days. That covered pulling data from 8 to 12 systems, consolidating it by hand in business intelligence tools, running scenarios, building a deck, and presenting it to the client.